`billing_policy` is the request field used by Linked billing, the beta Claude Platform OAuth feature that lets a customer's Claude organization pay for Claude API usage in your product. On the token counting endpoint, `/v1/messages/count_tokens`, the field has no effect: the endpoint accepts it and ignores it. Acceptance has a condition, which is that the request includes the `user-profiles-billing-2026-10-01` beta header. With the header in place, there is no need to strip `billing_policy` out ahead of a token count.